On a free Saturday morning, a technical writer named Ingrid wants to see what has opened up at the companies she follows, without clicking through each one and reading roles she would never take.

Recruiter BFF, a free job search plugin in the Claude marketplace, has a skill for this called find-jobs. The plugin's listing says it runs an on-demand job scan against three things: the user's saved searches, company job site searches, and watchlist. It then filters the results against what the user wants and shows the matches. Because the scan is on demand, Ingrid runs it when she asks for it. Scheduled scans are set up by a different skill in the same plugin, job-search-automation.